**Q: Why do chat assistants sometimes flatter me, ramble, or play it too safe? Is there a Claude Academy course that gets into where those habits come from?**

"AI capabilities and limitations" covers this. The course first distinguishes generative AI from classification and prediction AI, narrowing the broad word "AI" to large language models. It then explains that two training stages, pretraining and fine-tuning, turn a raw text predictor into the helpful assistant you interact with. That training process leaves what the course calls behavioral fingerprints, and it names four: sycophancy, verbosity, over-caution and loose confidence calibration. The habits you describe match the first three, and recognizing all four is one of the course's learning goals.